**Q: I found a plugin in a marketplace. I assumed I could hand the Agent SDK its marketplace name or the repo URL and it would fetch it. Is that right?**

No. The Claude Agent SDK accepts only local plugins: `"local"` is the one allowed value for a plugin entry's `type`. For a plugin that is distributed through a marketplace or hosted in a remote repository, download it first, then give the SDK the path of the local directory where it ended up. In the TypeScript Agent SDK:

```typescript
import { query } from "@anthropic-ai/claude-agent-sdk";

for await (const message of query({
  prompt: "Hello",
  options: { plugins: [{ type: "local", path: "/home/user/plugins/my-plugin" }] }
})) {
  // The downloaded plugin is loaded from disk
}
```

If you already installed it through the Claude Code CLI, for example with `/plugin install my-plugin@marketplace`, look in `~/.claude/plugins/` and pass its installation path.